A draft that Claude saved in an Outlook mailbox and that Outlook then refuses to open has three reportable outcomes in Claude for M365: it is gone, it still exists, or the add-in couldn't find out. The first outcome shows up in usage events as well as in the metric counting the press of Open. The other two appear as a label on that metric, which Anthropic receives, and not on usage events or traces. To determine the outcome, the add-in queries Microsoft Graph about the saved draft.